The grant-rfp-writer skill in Anthropic's small-business plugin says that signature routing, the work of getting forms to the people who must sign them, is counted backwards from the deadline like any other task. Its bad example shows what happens otherwise: the writer produces a strong technical approach, then learns on submission day that form SF-33 needs a wet signature and the director is out of town.